**"Add or edit domains" in Claude SSO setup**

"Add or edit domains" is the control in the Domains section of the Organization and access settings in Claude (Identity and access in Claude Console) that begins domain verification for single sign-on (SSO). In the "Update organization email domains" modal, the administrator enters each domain, clicks the "+" button, and clicks "Save" when finished. The added domains then appear in the Domains section. Clicking "Verify" to the right of a domain starts verification, where the administrator enters the domain in the text box and clicks "Continue."